Priya maintains a small open-source speech project and spends her days in a terminal. She wants one add-on that handles the routine chores on the site where her team hosts models and data: finding things, managing repositories and launching jobs. Hugging Face Skills, a plugin listed in the Claude plugin marketplace, is described as covering that ground. Its listing says it provides core Hugging Face Hub operations through the hf CLI, the command-line tool for the Hub. The operations named are skill installation, repo management, jobs, datasets, models, Spaces, and discovery. For Priya, that means the repository work, the job launches and the searching all fall within the scope of a single plugin. She would install Hugging Face Skills from its marketplace page and supply a Hugging Face account with an HF_TOKEN, which the plugin requires for authentication.